A developer who gets a disappointing reply from Claude may be tempted to rephrase the request. On Claude Platform, the better first move is to check what information the prompt never gave, because input largely determines output. If Claude was never told where the reply goes or what it should cover, those details need to be added. The order of work is to supply the missing facts, and only then to rework the prompt's wording.